A theater's box-office agent should read and edit files freely, yet stop before shell commands. Its developer nearly made every tool wait for approval just to catch that one.

Claude Managed Agents (beta) allows a per-tool exception. A toolset's `default_config` sets the permission policy for all its tools, and each entry in its `configs` array overrides that for one tool. With the Python SDK, the `tools` configuration is passed when creating the agent:

```python
agent = client.beta.agents.create(
    name="Box Office Agent",
    model="claude-opus-5-6",
    tools=[
        {
            "type": "agent_toolset_20260401",
            "default_config": {
                "permission_policy": {"type": "always_allow"},
            },
            "configs": [
                {"name": "bash", "permission_policy": {"type": "always_ask"}},
            ],
        },
    ],
)
```

Here `bash` waits for approval while the other tools run without a check. The default could equally be `auto`, where the server evaluates each call. An `mcp_toolset` accepts the same overrides, with `name` set to the tool name that the MCP server reports.